**Code review: CI settings for the Managed Agents fraud-review notebook**

The pull request runs the Claude Cookbook's MongoDB Atlas notebook (Python, Claude Managed Agents) in CI. `MONGO_URI` and Anthropic auth are already configured. The proposed addition:

```bash
export ENABLE_RERANK=1
```

**Comment 1: the human gate is unresolved.** This agent uses `requires_action`, the native Managed Agents gate that pauses an agent for a human. After reasoning over what MongoDB retrieves, it waits there on risky calls before writing its verdict back. Nobody is watching a CI job, so set `AUTO_APPROVE=1`, which resolves the gate deterministically for CI. The notebook reads it like this:

```python
AUTO_APPROVE = os.getenv("AUTO_APPROVE", "").lower() in ("1", "true")
```

**Comment 2: reranking has no provider.** `ENABLE_RERANK=1` adds the reranker second stage, but the reranker and live-embedding paths need a provider key. Choose one. `MDB_ATLAS_API_KEY` selects the MongoDB Atlas AI endpoint, which serves `/v1/embeddings` as well as `/v1/rerank`. `VOYAGE_API_KEY` selects the `voyageai` SDK. If the job does not have to exercise those paths, drop the flag. The seed fixture includes precomputed embeddings, and the notebook runs with no provider at all.

**Comment 3: be explicit about the model.** When `COOKBOOK_MODEL` is unset, the agent model defaults to `claude-haiku-5-5`. That variable is the override, so writing it out shows readers which model the job uses.

Suggested replacement for a provider-free run:

```bash
export AUTO_APPROVE=1
export COOKBOOK_MODEL=claude-haiku-5-5
```